**Q: If we amend the protocol and add a new risk, only people who enroll afterward need the updated consent form, correct? The ones already in signed once.**

No. Anthropic's clinical-trial-protocol skill, in the anthropics/life-sciences repository, says re-consent is required when a protocol is amended with new risks, and it applies to both groups. The amended informed consent form (ICF) is submitted to the IRB (institutional review board). Currently enrolled participants sign the updated form, and so do new participants. An earlier signature on the old version does not cover someone already in the study once the amendment introduces new risks.